Month-end reconciliation at a catering company turns up a charge for Claude usage that the bookkeeper can't match to expectations. The developer of the menu-quote generator reasons that Anthropic makes Claude, so Anthropic must explain the charge, and starts writing to them.

The message belongs elsewhere. The generator is built on Claude Models on Google Cloud (Anthropic managed), where Anthropic runs the Claude API while Google Cloud is responsible for access and billing. Billing questions for this offering are therefore answered by Google Cloud Support, at https://cloud.google.com/support. Before writing, the developer can also look at Google Cloud Marketplace (https://console.cloud.google.com/marketplace), where the subscription and billing are managed. Anthropic Support is the contact for matters about Claude itself, such as models, API errors, and rate limits.